Claude Managed Agents in a self-hosted setup make model calls from the customer's own server, and on Microsoft Foundry those calls are treated like other Foundry calls for legacy zero data retention (Legacy ZDR). The coverage has one condition: Legacy ZDR must be enabled for the Azure subscription that holds the Foundry resource. On Foundry, Legacy ZDR is off unless Anthropic has enabled it for that subscription.